It can take one more input before a thread reads what you already sent. This happens in Claude Managed Agents (beta) with async tools under three conditions: the thread was idle at `requires_action`, a call still waits on you after your message or answer, and a particular error comes as the thread starts to run again. Your earlier input then remains unread until the next one reaches the thread. The error is an `exhausted` error from outside a model request, meaning a `session.error` event with `retry_status` type `exhausted`.